About one hour is all the time a company has to use the link that a software vendor sends for applying to Anthropic. Collecting application details from legal, finance, cloud, product and security teams should start early, so an older link may have lapsed by the time the answers are in hand. The fix is to request a fresh one once ready. This is the vendor's link to Anthropic's Verification Portal, used to apply for zero data retention or the beta Enterprise Frontier Safeguards (EFS) program on Claude requests sent through the vendor's product.